# Porting Notes: Streaming Sessions in the Python and TypeScript Claude Agent SDKs

A streaming-input session takes several user messages in one conversation. These notes cover what changes when such code moves from Python to TypeScript.

**Sequencing a model switch.** Python code opens `async with ClaudeSDKClient(options=options) as client`, sends `await client.query(...)`, reads `client.receive_response()`, and calls the setters before the next query:

```python
await client.set_model("claude-opus-5")
await client.set_permission_mode("acceptEdits")
await client.query("Reply with exactly: done")
```

The TypeScript version passes `query()` an async generator of `SDKUserMessage` objects as `prompt`. The generator waits on a promise before yielding its second message. After the first `result` message, the loop runs the setters on `session`, the object that `query()` returned, and then calls the promise's resolver, named `startSecondTurn` here:

```typescript
await session.setModel("claude-opus-5");
await session.setPermissionMode("acceptEdits");
startSecondTurn();
```

**Seeing which model answered.** Python exposes `AssistantMessage.model`. TypeScript exposes `message.message.model` on assistant messages.

**Cap behavior that carries over.** In both languages the session outlives a turn-cap or spend-cap result, and the max-turns count restarts. Spend keeps adding up across messages. Once it reaches `max_budget_usd` / `maxBudgetUsd`, subsequent messages in the conversation end with the same budget result until a `/clear` resets the budget.

**An error path to add.** If the last response ends in an error result such as `error_max_turns`, the TypeScript loop throws. Surround it with a try block to continue.

**A method gained in TypeScript.** `updateSettings()` writes a single allowlisted key to a settings file. After `await session.updateSettings("localSettings", { outputStyle: "Explanatory" })`, the project's later sessions keep that output style, provided that they load `local` settings.